After finishing the Claude Cookbook's vulnerability detection notebook (April 22, 2026), Tomás has a Python agent that finds the planted bugs in `canary.c`, the tiny sample file shipped with it. He now wants it to read his team's firmware code, and his first idea is to paste files into the prompt.

The tutorial's suggestion was simpler: in the Claude Agent SDK, point the `cwd` option of `ClaudeAgentOptions` at a real checkout. The agent then explores that directory with Claude Code's built-in `Read`, `Grep` and `Glob` tools.

```python
from claude_agent_sdk import ClaudeAgentOptions

options = ClaudeAgentOptions(
    model="claude-opus-4-7",
    cwd="/work/firmware",
    allowed_tools=["Read", "Grep", "Glob"],
)
```

Authorization to assess the code is required for any real target. The tutorial also gives every agent an engagement context in its system prompt, stating that the work is authorized by the code owner, runs in an isolated read-only sandbox and feeds responsible disclosure. Tomás must keep those claims true.